**`user.custom_tool_result` is not proof of approval**

`user.custom_tool_result` returns the outcome of a custom tool call in Claude Managed Agents, and your client is not necessarily its author. With async tools, a script (started by the agent to make tool calls) can send the result itself when its calls can use a credential that the API accepts for that purpose. Such a result therefore does not prove approval. If one appears before you have sent yours, it is not yours. For a result that appears later, the call ID gives no indication of who wrote it.